A product designer has mockups from outside partners in one place and notes from customer interviews in another, and she needs several applications to share one look. Mid-Ohio Food Collective worked with similar inputs for FreshTrak, its software for pantries and food banks, and uses Claude Design for the job. According to Anthropic's case study, the team combines its UI partners' Figma designs with requirements gathered in customer interviews and is turning the result into a single design system for every FreshTrak application. Mark Mollenkopf, Director of Software Engineering, said the team is building its own design system and modern UI for all of its applications with Claude's support. "Converting Figma to a design system has enabled us to accelerate what we're doing on our new application," he said.